Fourteen days is the dividing line when Anthropic's regulatory-legal plugin, from the claude-for-legal repository, displays open regulatory comment periods. Items due in under 14 days appear in one table and those with more than 14 days remaining in another, each row giving ID, regulation, deadline, days left, decision and owner. Recently decided items follow, with ID, regulation, decision and rationale. At the bottom come the total number open and the number still undecided with a deadline under 30 days. This layout is the "Comment Period Tracker", the default view of `/regulatory-legal:comments`.